Retrieval Augmented Generation (RAG), which feeds Claude only the relevant chunks of a document, fits best with large documents or document collections where users ask specific questions that require just portions of the content. Its preprocessing complexity pays off in three situations: when the application must scale beyond what fits in a single prompt, when faster responses are wanted, and when costs have to be managed across many queries.